**Q: I'm designing a table for Code Artifacts pulled from Anthropic's Compliance API. What does each record contain?**

Each object in the `data` array from `GET /v1/compliance/apps/code/artifacts` (List Code Artifacts) has ten fields:

- `id` identifies the Artifact.
- `artifact_type` gives its kind, such as `code` or `claude_docs`.
- `name` is its current title.
- `organization_uuid` is the organization it belongs to.
- `owner_user_id` identifies the owner.
- `published_version_id` names the version that a non-owner viewer would see when `read_mode` permits.
- `read_mode` is `org`, `owner`, `public` or `users`.
- `updated_at` is the last update time.
- `user` holds the owner's ID and email address.
- `versions` lists up to roughly 20 recent versions, as metadata only.

Allow nulls for `name`, `owner_user_id`, `published_version_id`, `updated_at` and `user`. The `versions` array is empty for a Claude Doc or a Claude Sheet.